**Does Claude Platform on AWS have its own model IDs? And does `opus` always give me the latest?**

*I'm setting up Claude Code against Claude Platform on AWS. I assumed I'd need some AWS-specific model identifiers, and that typing `opus` gets me whatever came out most recently.*

Neither assumption holds. Claude Platform on AWS, the Anthropic-operated Claude API with AWS authentication and AWS Marketplace billing, takes exactly the model IDs that the direct Claude API takes, such as `claude-opus-4-8` or `claude-sonnet-5`.

An alias like `opus` is a short name that Claude Code translates into a specific version. On this provider, the translation comes from the defaults built into Claude Code for Claude Platform on AWS, and these can trail the most recent release. When you need a particular version, set the full model ID, for example `ANTHROPIC_DEFAULT_OPUS_MODEL=claude-opus-4-8`.